The file that a translation agency's developer is about to submit weighs 12 kB. It holds three certificates, and the root among them also signs for the agency's VPN. The aim is to let Claude reach the glossary tools.

An MCP tunnel in Claude Enterprise cannot take that file as your certificate authority (CA). The CA file must contain one certificate, encoded as PEM (the text format for certificates), at a size of 8 kB or less. The certificate has to be a private, self-signed root, and its use must be dedicated to the tunnel.

Trimming the bundle to a single entry would fix the count and probably the size, but the VPN root would still serve a second purpose. The developer instead generates a separate root for the tunnel alone, using ECDSA P-384, and provides only that certificate.